**Workspace > Manage > Privacy Controls on Claude Platform**

Workspace > Manage > Privacy Controls is the location in the Claude Platform developer console where an organization with zero data retention (ZDR) turns on retention for a workspace. Doing so lets developers who call the Claude API directly from Anthropic use covered models in that workspace. Covered models are Mythos-class models and other models Anthropic designates, whose prompts and outputs are retained for 30 days. The organization's other ZDR-enabled workspaces keep ZDR.